**Adjusting how hard Claude works without restarting**

Halfway through a session, Noor, who writes test automation for a retail app, realizes the job is harder than she thought. Her habit has been to quit Claude Code and relaunch it with different options.

She can change the effort level, which tells the model how many resources to spend, from inside the session. The `/effort` command has three forms:

```
/effort
/effort high
/effort auto
```

With no arguments it opens an interactive slider. Followed by a level name it sets that level directly, and `auto` resets to the model default. If Noor is also picking a model in `/model`, the left and right arrow keys adjust the effort slider there.

Both methods apply to the current session and future ones. Max is the exception: it stays session-only unless set through the `CLAUDE_CODE_EFFORT_LEVEL` environment variable.